The RT (Request Tracker) plugin for Claude names four kinds of ticket data that it supports when creating and updating tickets: custom fields, custom roles, links, and date fields. The plugin is an MCP server listed in the Claude marketplace, and it works on a live RT (Request Tracker) instance, which it reaches via the REST2 API.